**Q: I'm new to this. If I want Claude to run ads through AdWhispr Ads, how does it get to my ad account, and what kinds of campaigns can it set up?**

You connect your own Meta, Google, or TikTok ad account once via OAuth, an authorization method for granting an app access to an account. After that one-time connection, the AdWhispr Ads plugin for Claude can launch complete campaigns from chat. The supported types are Google Search, Performance Max, TikTok video, and Meta single-image or carousel ads from your own creative library.